Tom manages a plumbing firm and has two wishes. He wants something to happen each time a new job is logged, and he wants five years of old jobs pulled in. His software is not listed in the Claude connector directory.

For this case the build-connector skill in Anthropic's Small Business plugin uses a Zapier connection, on the condition that the directory has nothing and the tool is one of Zapier's 8,000+ apps. The mechanics are described in the skill's file `use-zapier.md`.

Tom's two wishes get different verdicts. Zapier is rated good for needs like "when a work order is created, do X," because it handles the trigger and the plumbing. It is rated poor for bulk historical pulls or anything high-volume, because Zapier bills per task and the arithmetic gets bad quickly. The five-year pull falls in that second group.